**Q: Quick spec rundown on Claude Fable 5.2, please. Especially: what effort do I get if I set nothing?**

You get `high`, which is the effort parameter's default for Claude Fable 5.2 on the Claude API. Effort steers adaptive thinking, the mode in which the model decides how much to think, and on Claude Fable 5.2 adaptive thinking is always on.

The base price is $8 per million input tokens and $40 per million output tokens. The context window holds 1M tokens, and max output is 128K tokens on the synchronous Messages API. Its reliable knowledge cutoff, the date through which its knowledge is most extensive and reliable, is Jun 2026.